A data analyst at a charity set up an agent to clean donation spreadsheets and blocked it from running shell commands. She worries that the first refused call will leave the run stuck, and she has begun drafting code to explain each refusal to the model by hand.

The Claude Agent SDK already tells Claude about refusals. When a tool call is denied, Claude receives a rejection message. From there it typically does one of two things: it attempts a different approach, or it reports that it couldn't proceed. If her agent asks for `Bash` and is denied, it might try another available tool such as `Grep`, or it might answer that the step could not be done. This is typical behavior rather than a guarantee, so she should read the final text in the `ResultMessage`, the message that marks the end of the loop.